Get Spend Limit (`GET /v1/organizations/spend_limits/{spend_limit_id}`), a beta organization endpoint of the Claude API, returns a `BetaSpendLimit` object on success with HTTP status 200. That object describes a configured cap on metered spend for one scope and period. The example response has ten top-level fields: `id`, `amount`, `auto_raise`, `created_at`, `currency`, `is_enabled`, `period`, `scope`, `type` and `updated_at`. Its `type` field is set to `"spend_limit"`.